**User preferences endpoint: what stopped being returned**

The user preferences endpoint belongs to the Compliance API on Claude Platform. A release note of January 5, 2027 reported that it had started to withhold saved instructions. The withholding covered some members, not every member. The endpoint was in beta when the change was announced, so the note described the behavior of a beta endpoint.